Internal shims in the Anthropic C# SDK (anthropics/anthropic-sdk-csharp) fill in APIs that are missing on netstandard2.0. They live in `src/Anthropic/Shims.cs`, `src/Anthropic/Core/HttpContentExtensions.cs` and `src/Anthropic.Bedrock/LocalShims.cs`. CLAUDE.md states that behaviour should be the same on every target framework. So when an API is absent on netstandard2.0, a contributor either uses an equivalent that exists everywhere or adds a shim, rather than compiling the behaviour out on one target.